A plan can be ordered by how likely the reviewer is to change each item. Data model changes, new type interfaces and anything user-facing go at the top, and mechanical refactoring goes at the bottom, because the requester trusts Claude with that part. Anthropic's Thariq Shihipar asks for this arrangement, delivered as HTML, in the sample implementation plan prompt in "A field guide to Claude Fable 5: Finding your unknowns," dated July 6, 2026.